**Q: My error handler gives up and shows the user a failure whenever the Claude API turns down the credit token on a fallback credit retry. That's the end of the road for the request, right?**

No, a rejected token leaves room to recover. A fallback credit retry is a retry that carries a credit token, and the Claude API can reject that token. When it does, the application steps down through simpler retries, so your handler should try those before reporting a failure. One constraint applies during the step-down: the retries should not run server tools twice. Claude Platform's example "Recovering from a rejected fallback credit retry" demonstrates the step-down with a sample and its result.